An internal auditor at a bank keeps hearing proposals for AI agents, and he wants to see how another financial firm structured its systems so that they could be governed and audited. He is looking for a talk by people who built such a thing themselves.

One Code with Claude session matches that request. In it, Tatsuto Fujii and Kentaro Someya walk through two things they built at Mizuho Financial Group: the AI Oriented Architecture, abbreviated AIOA, and an agent platform. The session description says that they built both to meet financial-grade governance and auditability, which are the subjects the auditor is asking about.

He can find the session's page at https://claude.com/code-with-claude/session/tyo-mizuho-ai-native-engineering. The same description places this work in a wider effort, saying that Mizuho is redesigning banking operations on the premise of AI.